A chart in Kwame's email assistant went blank after a teammate renamed a field in the saved data, and nobody noticed until a user complained. He wants such mismatches to surface while he is writing code. The project extends the email agent demo from the anthropics/claude-agent-sdk-demos repository.

Type safety is a stated benefit of the demo's UI State and Components Specification, which calls for full TypeScript support throughout the system. UI state is the persistent data that components render, and generics carry its type: `UIStateTemplate<T>` types the initial state, `uiState.get<T>` and `uiState.set<T>` type reads and writes, and `ComponentProps<T>` types what a React component receives.

```typescript
interface PackageState { packages: string[] }

function PackageCount({ state }: ComponentProps<PackageState>) {
  return <p>{state.packages.length} packages</p>;
}
```

Kwame should pass the same interface in each place, because `T` defaults to `unknown` in `UIStateTemplate` and `ComponentProps`.